Owen is a freelance illustrator whose computer holds client artwork next to personal folders. He wants Claude to process the artwork through a Model Context Protocol (MCP) server without a stray request landing on something unrelated.

MCP roots address this. Roots grant an MCP server access to specific files and folders on the local machine, and one of their benefits is preventing accidental access to sensitive files outside approved areas. Owen grants only his artwork folder as a root, which leaves everything else outside the approved area.

The protection has a condition: the MCP SDK does not enforce root restrictions automatically, so the server must implement the checks itself. A typical server calls a helper like `is_path_allowed()` before each file operation. On a server that does so, Claude gets an error when it tries a file outside the approved roots.